Getting answers grounded in a team's own knowledge is one purpose of connecting Claude to a Notion workspace. The method, as stated in the Claude marketplace, is to search the pages and databases that the workspace holds. This feature belongs to the Notion connector, whose listing gives it the heading "Find answers in your workspace" among four key features.